tres-onboarding, the full-pipeline skill of the TRES Finance plugin for Claude Code, stays out of single tasks that the user requests without mentioning onboarding. Its description routes those elsewhere. A request to "add wallets" belongs to tres-wallets-upload. "Validate balances" on its own goes to tres-asset-balance-validation, and "run a commit" on its own goes to tres-data-collection-commit.